Arrays, objects and nulls cannot be marked for exposure as custom HTTP headers in an MCP (Model Context Protocol) tool, and neither can a property that sits inside an object. A tool definition that tries any of these four has to be rejected, and the duty falls on the server. The marker in question is `x-mcp-header`, which maps a parameter to an `Mcp-Param-{Name}` header on the Streamable HTTP transport. These type restrictions belong to SEP-2243, created 2026-02-04, a Final proposal that does not reflect subsequent protocol changes.